**Q: Our team runs the Claude Code VS Code extension on Amazon Bedrock. Shell integration works and Attach Open File is on, but Claude sees neither terminal commands nor open tabs. What are we missing?**

Bedrock itself explains it. Terminal and tab access from the chat panel is unavailable on Amazon Bedrock and in other sessions that skip feature flags. If you use a third-party provider or turned off telemetry, check this cause.

A separate cause has the same effect: when the `claudeProcessWrapper` extension setting is set, terminal and tab access is unavailable too. Working shell integration and an enabled Attach Open File setting address two other common causes, which is why fixing those didn't restore access in your setup.